`memory_store_id` identifies the memory store attached to a Managed Agents session in the beta Claude API. It appears on resources with `type: "memory_store"` and is a string beginning with `memstore_`, matching this pattern:

```
^memstore_[a-zA-Z0-9_]+$
```

The store it points to must belong to the caller's organization and workspace.